**Claude API keys in third-party tools**

A Claude API key that is uploaded to a third-party tool or platform gives the developer of that tool access to the owner's Claude Console account. Examples of such platforms include a web-based IDE, a cloud provider and a CI/CD platform. A provider whose reputation the owner does not trust should not receive the key at all. With a provider that is trusted, the key should always be added as an encrypted secret and never written directly into code or configuration files.